The Claude for Financial Advisors plugin bundles Anthropic's advisor skills and connectors into a single install. For a firm that already holds an Enterprise license, installation happens in Cowork: open Cowork, find "Claude for Financial Advisors" in the plugin browser, install it, and follow the guided setup to connect the firm's tools. The marketplace offers a second way to install the same plugin.